**Q: When did the C# client for the Claude API get retries and cancellation? I also need to download files.**

All of those arrived together in version 10.0.1 of the Anthropic C# SDK, released on 2025-11-18. That release added:

- support for retries
- support for cancellation tokens, the .NET mechanism for cancelling an operation
- per-resource headers
- a file download method
- the `HttpResponse.ReadAsStream` method, for reading an HTTP response as a stream

If you are on an earlier release such as 0.2.0, upgrading to 10.0.1 also brings four breaking changes: `DateTimeOffset` replaced `DateTime`, service namespaces were flattened, some types were renamed, and null began to be interpreted as omitted in some properties.